To avoid representing server identity twice, the Model Context Protocol (MCP) dropped the top-level `DiscoverResult.serverInfo` field and moved the information into result metadata. The expectation, at the **SHOULD** level, is that a server attaches its identity to each result, except when it has been specifically configured otherwise. This change arrived with PR #3002, after the stateless proposal SEP-2575 had reached Final status, and the key it added to result `_meta` is `io.modelcontextprotocol/serverInfo`. Check the current specification for the latest rules.